**Are "verify your answer" lines still needed on Claude Opus 5?**

*Every prompt in our library ends with an instruction to double-check the result. I've always treated that as free insurance, so I planned to keep it when we switch to Claude Opus 5. Any reason not to?*

There is: on Claude Opus 5 that line can cost you. The model already verifies its work well without being asked, and a self-check instruction can push it into over-verification, which means extra tokens and extra latency. Remove lines like "Before you finish, verify your answer against [test criteria]" from prompts that target Claude Opus 5. The self-check remains a generally recommended Claude prompting technique that catches errors reliably, especially in coding and math, so treat this removal as advice specific to Claude Opus 5.